Someone who needs a budget, a financial model or a tracker, such as a recruiting tracker, can ask Claude for one in any chat. What comes back is a working spreadsheet, complete with tabs and formulas, which stays open to shared editing by that person, their teammates and Claude. Anthropic calls this Claude Sheets, and the Claude changelog files it under Artifacts.